**Q: Which workspaces qualify as a Linked billing app's default, and what's the safe pick if I'm unsure?**

A workspace qualifies when it isn't archived and the app's operator service account is a member of it. If in doubt, your organization's built-in workspace named **Default** always works, since every service account belongs to it.

In the Linked billing beta on Claude Platform, this is the workspace where requests with a customer's own access token run. To set it in the Claude Console, save an operator service account first, because the setting appears only after that. Then, on the app's **Client authentication** tab, find **Default workspace for platform auth mode OAuth tokens** under the operator service account, click **Choose workspace**, select one, and click **Save**.